**Usage and Cost Analytics API as the back-end source of per-customer usage**

Anthropic's Usage and Cost Analytics API breaks usage down by user profile, the record that an app creates in its own organization for each customer it links through Linked billing (part of Claude Platform OAuth, a Beta Service). Server code calls it with an Admin API credential. The counting rule matches the Claude Console: a profile's figures cover requests charged to your organization and also requests charged to the customer, so neither kind is left out of the totals.